# Questions and Answers: Signing and Upgrades for Zoom Meeting SDK Apps on Windows

The answers below reflect the Windows deployment guide in the Zoom plugin for Claude, found in the `partner-built` directory of Anthropic's `knowledge-work-plugins` repository.

**What does a release have to get right?**
Four requirements apply when a Meeting SDK app is released or published. Two concern what goes in the package: the SDK files from `\bin` and the required Microsoft VC++ runtime libraries. The other two concern process: protected SDK files must not be re-signed, and a cleanup command must be run for upgrades.

**Which files count as protected?**
There are eight. Five have names beginning with "Cpt": `CptControl.exe`, `CptHost.exe`, `CptInstall.exe`, `CptService.exe` and `CptShare.dll`. The remaining three are `zzhost.dll`, `zzplugin.dll` and `aomhost64.exe`. None of them can be re-signed, and none can have a new digital signature added.

**Why does my app report Error 105035?**
That error, along with fatal errors, results from re-signing a protected file or adding a signature to it. Fix it by changing the code signing process used during build and deployment so that it skips those eight files.

**What is the cleanup command, and when does it run?**
It applies when users move from an older version of the app to a newer one. Run it with administrator privileges, before the new version is installed:

```cmd
cptinstall.exe -uninstall
```

**What does that command protect against?**
Its purpose is to ensure that users who had an older package can use the share function normally once they have upgraded.